**Memo template in the vendor-agreement-review skill**

The memo template in the commercial-legal `vendor-agreement-review` skill, from Anthropic's claude-for-legal repository, begins with the work-product header and these fields:

```markdown
# Vendor Agreement Review: [Counterparty] [Agreement Type]

**Reviewed:** [date]
**Contract value:** $[amount] / [term]
**Our role:** Customer
```

The headings that follow are Bottom line, Deal-breaker check (✅ Clear or ⛔ Present), Issues by severity (grouped Critical → Low), Favorable terms, Missing provisions, Approval routing, and Redline package. The last one appears if requested and holds consolidated markup-ready language for all proposed changes.